Priya leads a small team that has built a shopping assistant for an outdoor gear store. They have a pile of test cases, and her question is when to run which of them. The commerce-evals skill in the commerce-builder Claude Code plugin (GitHub repository anthropics/commerce-agents) answers with a run pattern for shopping and merchant agent evals. It names four occasions, and each has its own set that runs and its own deciding signal:

- Every merge: the regression set runs, and a pass threshold per set decides.
- While changing one flow: that flow's targeted set runs, and its failure set decides.
- Choosing or upgrading a model: everything runs, and two failure sets are compared.
- In production: a judged sample of live traffic is scored, and the trend per dimension decides.

The repository ships no eval harness, so Priya's team builds the suite against its own catalog, orders and fixtures.